How does a Rust event loop tell whether a stream event from Claude holds text to display? In the Claude API Rust SDK, it asks the event for its text delta, meaning the latest fragment of generated text, and receives an `Option`. The method that answers is `text_delta()`.

```rust
if let Some(text) = event.text_delta() {
    print!("{text}");
    std::io::stdout().flush()?;
}
```

When the result is `Some`, `text` is bound to the fragment and the block prints it. Otherwise the block is skipped and the loop moves on. The `flush()` call needs `use std::io::Write;` at the top of the file.